**Q: I'm about to open a repo I've never seen before, and I want to be the one approving what Claude Code does. How should I launch it?**

Start the session in Manual mode, whose config value is `default`:

```bash
claude --permission-mode default
```

In Manual mode, Claude Code pauses for your approval before most actions that edit files, run shell commands, or reach the network. File reads inside your working directories go ahead without a prompt, as do actions such as starting a subagent. This is the setup suited to unfamiliar code and sensitive work, and it doesn't need a sandbox, container, or other isolation. The CLI also accepts `manual` as an alias, so `claude --permission-mode manual` does the same thing.